**Decision guide: does Engineering Spikes match the work at hand?**

A team browsing the Claude marketplace on claude.com can check the Engineering Spikes plugin against its own needs by asking four questions. Each answer rests on what the plugin's marketplace listing says.

*Is the work a spike with a time limit?* An engineering spike is a brief piece of exploratory work done to settle a technical question. Engineering Spikes is listed as a way to plan spikes that are timeboxed, meaning they have a set amount of time.

*Does the final choice need to point back to its support?* According to the listing, the plugin traces evidence to decisions. That fits a team that wants a conclusion linked to the findings behind it.

*Are there two audiences for the result?* The listing says that the plugin delivers stakeholder documents and technical documents separately. Consider a team whose engineers and whose stakeholders both need to read the outcome of a spike: the stated design gives each group its own document.

*Does the team keep its documents in Confluence?* Confluence, a team documentation tool, is the place for which the listing says those documents are delivered.

Anyone who also wants to know where the plugin comes from will find two details on the entry. Engineering Spikes was made by Lex from SigmaStudioz, and the Claude marketplace marks it "Anthropic verified."